**Default proxy behavior of the Claude Desktop on 3P app**

The Claude Desktop on 3P app, when it has no proxy-related configuration, follows the operating system's proxy settings. This includes a PAC (proxy auto-configuration) script or automatic proxy detection if the OS is set up that way. PAC rules are evaluated per request, so different hosts can go to different proxies or connect directly, exactly as the script says.